Engineers at a sensor startup keep sending write-ups of new ideas to the company's only patent attorney, and he wants a consistent initial screen for each one. The same week, a colleague reports that a competitor's product looks like a copy, without being sure which kind of right is involved.

Two commands in the ip-legal plugin of Anthropic's Claude for Legal repository fit these jobs. `/ip-legal:invention-intake` runs a first-pass screen of an invention disclosure, covering novelty, obviousness, §101 and bar dates. `/ip-legal:infringement-triage` handles the competitor question, because it triages infringement across all four intellectual property (IP) rights.

Both commands are early-stage tools, a screen and a triage. What they produce is a draft for attorney review and not a legal conclusion, so the attorney verifies each result before anyone relies on it.